# Timeline of a Session in the Zoom Video SDK for Web

This timeline traces an example session from creation to exit, using calls from the singleton hierarchy guide in the Zoom plugin's video-sdk skill, found in Anthropic's knowledge-work-plugins repository.

**Creating the client.** The app calls `ZoomVideo.createClient()` and receives a `VideoClient`, which the guide treats as the Web SDK's root object. The Windows SDK has a different root, `IZoomVideoSDK`. By the guide's count, the Windows hierarchy reaches at most 5 levels and the Web hierarchy at most 4.

**Joining.** The app awaits `client.join(...)` and only then asks for the Stream, the object that handles media. An earlier request would return undefined.

```javascript
await client.join(...);
const stream = client.getMediaStream();
```

**Looking at who is present.** The participants come from `client.getAllUser()`, and the current user's own details come from `client.getCurrentUserInfo()`.

**Speaking.** Audio begins with `startAudio()` on the stream. During the session, `muteAudio()` and `unmuteAudio()` switch between muted and unmuted.

**Presenting.** The user shares a screen through the stream's `startShareScreen(canvas)` and finishes with `stopShareScreen()`. When another participant is sharing, `startShareView(canvas, userId)` displays that share.

**Exiting.** One method covers two outcomes, and its argument decides which one. Calling `client.leave()` leaves the session, whereas `client.leave(true)` ends the session.